# Briefing: What to Know Before Adopting the Zoom Cobrowse SDK

**Subject.** The Zoom Cobrowse SDK adds co-browsing to a website, so that an agent can work alongside a customer on a page. This briefing summarizes the `zoom-cobrowse-sdk` skill, a reference included in the partner-built Zoom plugin for Claude in anthropics/knowledge-work-plugins.

**Capabilities.** The skill covers six features. Annotation tools allow drawing and highlighting and include a vanishing pen. Privacy masking hides sensitive fields, which are chosen with CSS selectors. Remote assist lets the agent scroll the page that the customer is viewing. Multi-tab persistence keeps one session going across browser tabs, and auto-reconnection recovers it after a page refresh. BYOP, short for Bring Your Own PIN, supplies custom PINs and goes with npm integration.

**Integration routes.** Working examples exist for both parties. The customer's website can take the SDK by CDN or by npm. The agent's side can be an iframe or an npm setup.

**Browser floor.** The minimum versions that the skill gives are Chrome 80, Edge 80, Firefox 78 and Safari 14, and Internet Explorer is excluded. Privacy modes and third-party cookie requirements impose limitations on top of that.

**Known trouble spots.** The skill's troubleshooting guides single out five common failures: the SDK does not load, tokens fail to generate, the agent cannot connect, fields stay unmasked, or a refreshed session does not come back. A separate CORS and CSP guide explains `Access-Control-Allow-Origin` and `Content-Security-Policy` headers, along with how to handle iframes from the same origin and from other origins.